`parentSettingsBehavior` is the Claude Code settings key that affects how the Claude Code policy and the Claude Desktop policy combine. For a machine's first Claude Code managed settings, an administrator of Claude Desktop on third-party (3P) sets it to `"merge"` in those settings. The place to set it differs for two kinds of Code session: those that get server-managed settings, where the Claude API is the provider, and those to which a Claude apps gateway sends `code` settings.